**Where does the Claude for Healthcare plugin save its files on my machine?**

It saves them under your home directory, in `~/.claude/data/healthcare/<component-name>/`. That location comes from `plugins/healthcare/CLAUDE.md`, the conventions file for Anthropic's Claude for Healthcare plugin in the GitHub repository anthropics/healthcare. The rule covers two kinds of writers: the plugin's skills and the MCP servers bundled with it. Each component gets its own subfolder beneath `~/.claude/data/healthcare`, and the subfolder carries the server's name rather than the skill's. The contracts skill's server, for example, writes to `documents/`. That parent directory is the default; setting `$CLAUDE_HEALTHCARE_DATA` moves it somewhere else.